# Design note: selecting a Google Cloud offering for Claude Code

**Context.** Our team will run Claude Code through Google Cloud, where two offerings exist. Google Cloud (Anthropic managed) reaches the Anthropic-operated Claude API through our Google Cloud project and is selected with `CLAUDE_CODE_USE_ANTHROPIC_GOOGLE_CLOUD`. Google Cloud (Google managed) is operated by Google as part of its Agent Platform, formerly Vertex AI, and is selected with `CLAUDE_CODE_USE_VERTEX`.

**Requirement 1: Claude Code GitHub Actions.** The Google managed offering supports it, and the Anthropic managed offering does not. GitLab CI/CD would work on both, but our repositories use GitHub Actions.

**Requirement 2: web search in the CLI.** The Anthropic managed offering has it. On the Google managed offering it is available for Opus 4, Sonnet 4, Haiku 4.5, and later models only.

**Requirement 3: MCP tool search.** On the Google managed offering, tool search isn't supported on models earlier than Claude Opus 4.5, Claude Sonnet 4.5, and Claude Haiku 4.5. This floor is higher than the web search floor for Opus and Sonnet: Sonnet 4 would give us web search without tool search.

**Requirement 4: auto mode.** Both offerings have it. The Google managed one adds version conditions, which are Claude Code v2.1.328 or later with Opus 4.6 or Sonnet 4.6, and v2.1.293 or later with Haiku 5.5.

**Decision.** We adopt Google Cloud (Google managed), because only it meets the GitHub Actions requirement. Developers use Sonnet 4.6, which clears both model floors, and run Claude Code v2.1.328 or later so that auto mode works with that model.